Retry logic is a recommended part of any application that uses the Message Batches API, together with regular checks of the batch's processing status. Retries target the requests that failed. When one request in a Message Batch fails, the processing of the other requests is not affected, so the application can keep the successful results and resend the failures.